Directing an AI one step at a time has a limit: the time savings stop when the person leaves the conversation. The alternative is to delegate an entire workflow and to have a way of knowing whether what comes back deserves trust. That approach is called working agentically, and it is taught under the heading "Learn to work agentically" in the Claude Academy course AI Fluency for Scientists (beta).